**Q: What do the last two parts of the Prior Authorization Review skill's audit report contain? I'm after timing, quality numbers and appeals.**

A: In the audit justification document from this anthropics/healthcare skill, Audit Trail holds the timing and quality data. It lists all MCP connectors and data sources consulted. Its review timestamps are request received, assessment completed and total review time. Its quality metrics are clinical extraction confidence, overall assessment confidence and average criteria evaluation confidence.

Regulatory Compliance comes last. It contains a Decision Policy Matrix checklist covering provider verification, code validation and criteria evaluation results. Appeals process information also appears there, but only where applicable for DENY decisions.